**Lookup table: Resumable Messages by model on AWS and Azure-hosted Foundry**

Start from the model you want and read across. "Yes" means that the platform lists the model for the Resumable Messages beta on the Messages API, which lets a single assistant turn continue over several requests by way of a resumption token.

| Model | Amazon Bedrock | Amazon Bedrock (bedrock-runtime) | Claude Platform on AWS | Microsoft Foundry (hosted on Azure) |
| --- | --- | --- | --- | --- |
| Claude Fable 5.2 | No | Yes | Yes | No |
| Claude Fable 5.1 | Yes | Yes | Yes | No |
| Claude Fable 5 | Yes | Yes | Yes | No |
| Claude Mythos 5.2 | No | Yes | No | No |
| Claude Mythos 5.1 | Yes | Yes | No | No |
| Claude Mythos 5 | Yes | No | No | No |
| Claude Opus 5.6 | No | No | Yes | No |
| Claude Opus 5.5 | Yes | Yes | Yes | Yes |
| Claude Opus 5 | Yes | Yes | Yes | Yes |
| Claude Opus 4.8 | Yes | Yes | Yes | Yes |
| Claude Sonnet 5.6 | No | No | Yes | Yes |
| Claude Sonnet 5.5 | Yes | Yes | Yes | Yes |
| Claude Sonnet 5 | Yes | Yes | Yes | Yes |
| Claude Haiku 5.5 | Yes | Yes | Yes | Yes |

Two conditions limit the Bedrock columns. AWS GovCloud is excluded from both, and the bedrock-runtime column holds for InvokeModel calls, not Converse calls.

The Bedrock columns disagree on three rows: Fable 5.2, Mythos 5.2 and Mythos 5. On AWS, Opus 5.6 and Sonnet 5.6 get a "Yes" from Claude Platform on AWS alone. The Azure-hosted Foundry column is empty for the whole Fable and Mythos families.